**Why a subscription-only customer never gets past linking**

One of your customers holds a Claude subscription but has no Claude API access of its own, and it tries to connect its organization to your OAuth app. The link isn't possible. Charging an app's requests to a customer requires that the customer's organization already pay Anthropic directly for API usage through prepaid credits or invoiced billing. That requirement defines who is eligible for Linked billing, a feature of Claude Platform OAuth that is currently in beta.